A museum educator named Tomasz is planning visitor feedback for a new exhibit. He needs to draft a questionnaire, revise it, locate it later, look it over, send it out and read the answers, and he wants to know whether one Claude add-on covers all six jobs.

Jotform's Survey Builder plugin in the Claude marketplace includes six components that line up with his list. `create-survey` makes a new styled survey from an idea, and `edit-survey` changes questions, order or design. `find-surveys` browses or finds survey forms, while `show-survey` previews one survey without changes. `share-survey` shares the checked respondent link or manages collection, including publication. `survey-results` explores responses, ratings, recommendation scores, themes and individual replies. Tomasz connects his Jotform account to work with the forms he can access.